Firmware bugs at a smart thermostat maker get reported in several Slack channels, and the engineering lead wants Claude to search the tracker before opening a ticket, wherever it has the tracker tools.

Claude gets those tools from a Claude Tag Bundle, a named set of access whose instructions are shared by every place it is attached. One call in the Python SDK replaces the instructions:

```python
client = anthropic.Anthropic()

bundle = client.beta.organization.claude_tag.bundles.update(
    "capp_011CZkZjLP1cWxj5EtMmdgbq",
    instructions="Look for an open issue before you file one.",
)

print(bundle.instructions)
```

The first argument is the Bundle's `capp_` ID. The text has to follow the rules for Bundle instructions, and only sessions started after the update receive it. Making the change takes an Enterprise Admin API key in `ANTHROPIC_API_KEY` with the `write:claude_tag` scope. The Claude Tag API is a beta feature open to Claude Enterprise organizations only.